A code-review bot flagged the wrong file in a pull request. The developer scrolls the session's main feed and sees only that the security helper started and finished, with nothing about how it reached its conclusion.

In Claude Managed Agents (beta), the session-level stream is the primary thread, and it's condensed on purpose. Critical events from subagents are proxied to it, including blocking ones such as tool permission requests, but a subagent's full activity isn't. A particular agent's reasoning and tool calls are found in its session thread.

Every session thread has a separate event stream:

```
/v1/sessions/{session_id}/threads/{thread_id}/stream
```

There are two ways in. Stream the thread to follow a review that's under way, or list the thread's events to study one that already happened. The thread's ID comes from `session_thread_id` on the `session.thread_created` event that the primary stream delivered.